**`/v1/messages`: models and data handling status**

`/v1/messages` is the endpoint of the Claude Messages API, used for standard calls that generate Claude responses. The Messages API is available on every model. For data handling, it is eligible for zero data retention and for HIPAA readiness. The zero data retention eligibility has a qualification: restrictions apply to the models classed as Covered Models.